**Trimming a retry so that its token redeems**

Sometimes a retry of a refused Claude request carries too much. It may repeat settings that the fallback model rejects, or it may set `fallbacks` next to the token. In both cases the cure is deletion. Rejected settings are named in `fallback_credit_token: {fields} must be omitted from the retry to redeem the token`, and the same token goes out again once they are gone. The other case returns ``fallback_credit_token: cannot be combined with `fallbacks` ``. Both errors belong to the fallback credit beta (`fallback-credit-2026-07-01`).